A co-founder of a bicycle courier business is gathering company details to personalize her HR assistant and wants to know which facts to collect from her accountant and insurance broker. Anthropic's HR Plugin reads them from a `settings.local.json` file, and its README gives this template with placeholder values:

```json
{
  "company": "Your Company",
  "headquarters": "City, State",
  "employeeCount": 500,
  "benefits": {
    "healthInsurance": "Provider Name",
    "pto": "Unlimited / X days",
    "parentalLeave": "X weeks"
  },
  "compensation": {
    "currency": "USD",
    "equityType": "RSU / Options",
    "vestingSchedule": "4 years, 1 year cliff"
  }
}
```

Three simple fields describe the business: `company`, `headquarters` and `employeeCount`, the last written as a number. The `benefits` object holds `healthInsurance`, `pto` and `parentalLeave`. The `compensation` object holds `currency`, `equityType` and `vestingSchedule`. She replaces the placeholders with her own values; if the file isn't configured, the plugin asks for this information interactively.